**Troubleshooting: problems after changing the model in Claude Managed Agents**

These entries cover agents on Claude Managed Agents (beta) whose `model` field is being updated to a new Claude model.

**The update returns a 400 error.** One cause is a setting in `model` that the new model doesn't support, in which case the agent is left as it was. Another is a missing `inference_geo`, the pin on where inference runs. An agent that lists other agents with the same pin gets the 400 when the update omits it, so include the pin. In the ordinary case there is no error, and the pin is simply lost.

**The update worked, but sessions emit `session.error` on model calls.** The workspace may lack the data retention that the model requires, which doesn't necessarily block the update. Retention, model access and rate limits are all things to verify beforehand.

**Progress text between tool calls stopped appearing.** On some models, Claude Opus 5.5 among them, longer text written between tool calls might not be delivered to your client. An `agent.thinking` event with no text arrives where an `agent.message` event would have been. If users see these updates, prompt the agent to limit each to one short sentence.

**A turn ended without the work being done.** Inspect the `session.status_idle` event. The type `refusal` on `stop_details` or on `stop_reason` means that the turn was refused. Refusals lacking details can pass for an ordinary end of turn.

**Fast mode is off.** An update to a new model that omits `speed` leaves it at `"standard"`. Send `"fast"` to keep fast mode, at premium prices, on a model that supports it.